**`gitlab.example.com` is allowlisted, but the repo path is `platform/backend/payments`. Any setting to make nested groups work in self-hosted Claude Managed Agents?**

That repository can't be used. A repository URL for self-hosted Claude Managed Agents has one owner and one repository name, and your path has an extra level because `backend` is a GitLab subgroup. Listing the host in `git.allowed_hostnames` only permits the host and doesn't loosen the URL rule. A path such as `platform/payments` has the required shape. If you move the project, give sessions the new URL directly, since the server refuses redirects.